The microsoft-code-reference skill belongs to the Microsoft Docs plugin for Claude. It validates SDK code by comparing it with official API references and working examples. According to the plugin's marketplace listing, the check confirms three things before the code ships: method signatures, parameter types and deprecation status. It is one of the plugin's three skills, alongside microsoft-docs and microsoft-skill-creator.